The **SSH host** field in Claude Desktop's Add SSH connection dialog accepts the name of a `Host` entry from `~/.ssh/config`, such as `devbox`. Desktop then connects the SSH session, which runs Claude Code on the remote machine, with that entry's settings, including `IdentityFile`, `CertificateFile`, `ProxyCommand`, and `ProxyJump`. Kerberos sign-in is supported as well, provided your SSH config turns it on for that machine. On Windows with a Claude account, Desktop can use its built-in SSH client, and then `ProxyJump`, Kerberos, and `CertificateFile` require connecting through Microsoft's OpenSSH client.